A DevOps lead is puzzled by two reports. Cloud sessions on the team's self-hosted runner have no connectors even though she set `allowAllClaudeAiMcps`, the Claude Code managed setting that restores claude.ai connectors under exclusive control. Meanwhile a colleague using the Claude desktop app over SSH has had his connectors all along, despite the lockdown.

Both reports are correct, because cloud sessions and the desktop app's local and SSH sessions receive connectors another way than Claude Code fetching them itself.

- A `managed-mcp.json` on the host that runs a cloud session, such as a self-hosted runner host, suppresses that session's connectors whether or not `allowAllClaudeAiMcps` is set.
- No `managed-mcp.json` reaches the connectors that the desktop app delivers to its local and SSH sessions.

So the setting cannot bring connectors back on the runner while the file is deployed there, and the file cannot remove the colleague's desktop connectors.